Smart reports, which Anthropic released in beta for Claude Enterprise plans on September 10, 2026, cover four subjects. A report describes the work getting done with Claude, states what it costs, identifies where sessions run into friction, and points out which repeated patterns are worth packaging as shared skills. Admins request the reports for a team of their choosing.